Four steps repeat whether a scientist brings a new idea, a project problem or a strategic question: a request for the short version in 1-2 sentences, a rephrasing summary capped at one paragraph that demonstrates understanding, a request for a bit more detail, and guidance through whichever numbered modules of the framework apply. Claude is instructed to follow this sequence at all three entry points of scientific-problem-selection, a skill in the bio-research plugin of Anthropic's GitHub repository anthropics/knowledge-work-plugins.